The default of `display`, a field inside the Claude API's `thinking` parameter, is omitted on Opus 4.7+, Sonnet 5+, Fable 5/5.1/5.2 and Mythos 5/5.1/5.2. Under that default, the thinking text in the response is empty. An application that wants to see the thinking opts in by setting the field to `"summarized"`. The two Anthropic Python SDK arguments below differ only in that field:

```python
thinking={"type": "adaptive"}                           # empty thinking text
thinking={"type": "adaptive", "display": "summarized"}  # thinking summary shown
```

With Claude Opus 5.6 and Claude Sonnet 5.6, a streamed summary arrives only when its thinking block finishes.